Dimitri manages a bookshop's inventory automation and wants his deployed agent to have the shop's memory store attached. A friend at another company offers the ID of a store already filled with useful notes, and Dimitri wonders whether he can point at that instead.

He cannot. In the Anthropic Terraform provider's `anthropic_beta_deployment` resource, the `resources.memory_store` block has three optional attributes: `access`, `instructions` and `memory_store_id`. The ID has the form `memstore_...`, and it must belong to the caller's organization and workspace. His friend's store fails that condition, so Dimitri uses one from his own organization and workspace:

```terraform
memory_store = {
  memory_store_id = "memstore_..."
  access          = "read_write"
  instructions    = "Keep supplier notes here."
}
```

Here `access` sets the mount's access mode and `instructions` tells the agent how to use the store.